A React contractor picking up a finished backend is tempted to start with the board, the most visible screen. Phase 3 of the Canopy build plan, in Anthropic's archived riv2025-long-horizon-coding-agent-demo repository, begins lower down. First comes a typed fetch wrapper using endpoints from `@canopy/shared`, the package that holds the API contract. React Query hooks then wrap it, such as `useProjects`, `useIssues` and `useSprints`. Only after that come React Router routing, the global layout, and project and issue CRUD (create, read, update, delete). The board and backlog follow with drag-and-drop, then sprint management and planning, and epics. Later steps add search with MiniSearch, a JQL-like filter parser, burndown and velocity charts, and a dashboard home page. The plan says to commit after each major feature group.